A Terraform configuration that manages Claude Tag doesn't have to supply a beta header, because the Anthropic provider attaches `experimental-claude-tag-2026-10-21` automatically. Errors and throttling seen during an apply follow the same error codes and rate limits as direct requests, and settings accept the same values. All of these come from the underlying Claude Tag API, which is in beta and which only a Claude Enterprise organization can use.